**When code and environment disagree about the project**

If the shell exports `ANTHROPIC_GOOGLE_CLOUD_PROJECT=staging-project` while the code passes another project at construction, a beta client for Claude Models on Google Cloud (Anthropic managed) uses the one in the code. The same precedence holds for the workspace ID. This Python client targets `prod-project` whatever the environment says:

```python
from anthropic import AnthropicGoogleCloud

client = AnthropicGoogleCloud(project="prod-project", workspace_id="wrkspc_...")
```

Ruby shares Python's names. TypeScript and PHP take `project` and `workspaceId`, while Go's names are `Project` and `WorkspaceID`.